For a simple roll-forward check in TRES Finance, the lighter and faster choice is Asset Roll Forward. A full on-chain versus book comparison calls for something larger: a report with 57 columns spread over 7 tabs and 5 layers of checks. That report is Ledger Reconciliation, API type `RECONCILIATION_LEDGER`, which the tres-report-advisor skill of the TRES Finance plugin for Claude Code calls the most comprehensive of the reconciliation reports.